**Migration notes: moving a crontab onto Managed Agents**

Teams that already launch agent jobs from a server crontab can hand the scheduling to Claude Managed Agents. Its scheduled deployments (beta header `managed-agents-2026-04-01`) create a session at each firing.

*What carries over.* A deployment's `schedule.expression` is standard POSIX cron with five fields, `minute hour day-of-month month day-of-week`. Each schedule also names its `timezone` as an IANA identifier such as `"America/Los_Angeles"`.

*What to count.* One schedule belongs to one deployment, and the ceiling is 1000 scheduled deployments per organization. A larger inventory means a request to Anthropic support.

*What to reschedule.* Matching uses the local wall clock, so an 8:00 PM New York job written as `"0 20 * * *"` stays at 8:00 PM through EST and EDT. Early-morning entries are the risk. A 2 AM job is skipped on the spring-forward day because that time never occurs, and a time that repeats on the fall-back day fires twice. Where a missed or doubled run is unacceptable, use UTC or pick an hour outside 1-3 AM local.

*What shows failed launches.* Deployment run records cover every trigger attempt. This TypeScript loop prints the failed ones:

```typescript
for await (const run of client.beta.deploymentRuns.list({
  deployment_id: deployment.id,
  has_error: true,
})) {
  console.log(run.created_at, run.error?.type, run.error?.message);
}
```

Over raw HTTP the request is `GET /v1/deployment_runs?deployment_id=...&has_error=true`.

A failed run has `type: "deployment_run"`, its `id`, the `deployment_id` and `created_at`. Its `session_id` is null. `trigger_context` describes the trigger, for instance `{"type": "schedule", "scheduled_at": "2026-05-09T00:00:00Z"}`. `error` holds a `type` and a `message`, with `environment_archived_error` reported when the environment is archived, and `agent` gives the agent's `id` and `version`.